**Q: Switching our Plugin to another version returns `skill_name_taken`, yet I can't find any clashing skill when I list things through the API. What's colliding?**

The clash is with an organization skill that the Plugins API does not list, which is why you can't see it there. For a Plugin in the organization's library marketplace, Update Plugin (`POST /v1/organizations/plugins/{plugin_id}`, Claude Enterprise only) checks whether the requested version would add a skill sharing its name with such an organization skill. If so, the request is refused with HTTP 409 and `error_code` `skill_name_taken`. Read `details.skill_name` in the error to see the name involved. The check concerns versions other than the one currently served.